**Q: Can my MCP client find out anything about a server before it actually connects?**

Yes. The MCP Server Cards extension exists for that purpose. It is an official Model Context Protocol extension, kept in the `modelcontextprotocol/ext-server-card` repository, and it provides HTTP discovery of an MCP server's metadata so that a client can learn about the server ahead of a connection.

Check its maturity before you build on it. Server Cards is at the Beta stage, where real usage is welcome but breaking changes can still happen and are documented when they do. A Beta extension heads either to Stable or into the core specification, and Server Cards has not yet stated which of those two destinations it is aiming for.